**Account-level and meeting-specific subscriptions in Zoom, compared**

Zoom event mechanisms differ in scope, that is, in which meetings they report on. The event-subscription guide in the Zoom plugin, a partner-built Claude plugin in the anthropics/knowledge-work-plugins repository, marks this as a critical distinction and states that most subscriptions are account-level, not meeting-specific.

| Mechanism | Scope | How it narrows to a meeting |
|---|---|---|
| Webhooks | Account-level | The handler filters by meeting ID |
| WebSockets | Account-level | The handler filters by meeting ID |
| Reports API | Account-level | The query uses the meeting ID |
| Meeting SDK | Meeting-specific | Only the joined meeting's events arrive |
| RTMS | Meeting-specific | Only one specific meeting's events and media arrive |

For webhooks and WebSockets, the guide gives a firm warning: "You cannot dynamically subscribe to webhooks/WebSockets for a single meeting". Both are configured in the Zoom Marketplace portal when the app is created, and they receive events for every meeting in the account. Selecting the relevant ones by meeting ID is the job of the application's code.

The two meeting-specific mechanisms correspond to the guide's third and fourth patterns. The Meeting SDK underlies Pattern 3, client-side SDK events, which chains the skills `zoom-rest-api` → `zoom-meeting-sdk` and serves in-meeting participant events and real-time UI updates. RTMS is the mechanism of Pattern 4, real-time media events, which chains `zoom-rest-api` → `rtms` and serves bot-based transcription, recording and AI analysis.